**New to Claude vision: before I shrink images myself, which numbers go into the size calculation?**

Start by finding out which resolution tier your Claude model belongs to, since each tier has its own edge limit and visual token budget. Then hand those two limits to Anthropic's reference Python helper:

```python
import math


def count_image_tokens(width, height):
    return math.ceil(width / 28) * math.ceil(height / 28)


def resized_size(width, height, max_edge=1568, max_tokens=1568):
    def fits(w, h):
        return (
            math.ceil(w / 28) * 28 <= max_edge
            and math.ceil(h / 28) * 28 <= max_edge
            and count_image_tokens(w, h) <= max_tokens
        )

    if fits(width, height):
        return (width, height)
    if height > width:
        resized_h, resized_w = resized_size(height, width, max_edge, max_tokens)
        return (resized_w, resized_h)

    aspect_ratio = width / height
    lo, hi = 1, width
    while lo + 1 < hi:
        mid = (lo + hi) // 2
        if fits(mid, max(round(mid / aspect_ratio), 1)):
            lo = mid
        else:
            hi = mid
    return (lo, max(round(lo / aspect_ratio), 1))


resized_size(1920, 1080)                                  # standard tier
resized_size(1920, 1080, max_edge=2576, max_tokens=4784)  # high-resolution tier
```

Leaving both limits out gives `max_edge=1568` and `max_tokens=1568`, which describe standard-tier models only. A high-resolution-tier model needs `max_edge=2576` and `max_tokens=4784` passed explicitly.